**Is a name alone enough at the top of SKILL.md?**

*The body of my Agent Skill already explains everything, so a second header field feels redundant.*

A name alone is not enough. The YAML frontmatter, the metadata block of a Skill's `SKILL.md` file, requires two fields: `name` and `description`.

```yaml
---
name: analyzing-spreadsheets
description: Processes Excel files and generates reports. Use when the user asks to analyze a spreadsheet.
---
```

The body cannot stand in for the description. At startup, only the name and description of each Skill are pre-loaded, and Claude reads the rest of `SKILL.md` only when the Skill becomes relevant. The `description` must be non-empty and should state what the Skill does and when to use it.